# Questions and Answers on the Verifiable React Sample

**What is it, and where is it?**
Verifiable React is phase 3 of "How We Claude Code," a workshop sample in Anthropic's GitHub repository anthropics/cwc-workshops. The folder is `how-we-claude-code/phase-3-verify`, and it contains a small Vite + React todo app. The sample is unmaintained and closed to contributions.

**What is the app trying to show?**
It demonstrates a design in which an AI agent can trivially verify every piece of the app at runtime. Verification is not left only to a human reading code or to a test suite running offline.

**How does an agent look at one piece without the rest of the app?**
Each component or feature is registered as a unit, and each unit has fixtures, which are named, reproducible render configurations. Every unit × fixture combination gets its own deep-linkable route:

```
/verify/:unit/:fixture
```

The route mounts that unit alone, in a known state, with no app shell. An agent or Playwright navigates there, observes and reads the result. Adding `?chrome=0` to the URL gives a clean screenshot.

**What keeps a unit from covering only easy cases?**
A fixture marked `probe: true` is an adversarial edge case. The README holds that a unit with zero probe fixtures has only replayed the happy path, so `matrix.test.ts` demands at least one probe fixture from every unit.

**Could a team add visual diffs, a perf budget or i18n checks?**
The README names those three as examples of new kinds of verification. Checks are performed by pluggable verifiers that inspect a mounted unit and are independent of components, so the work consists of adding a file and registering it. The components themselves need no changes.